Gaps, in the asset-comps skill's competitive map (Anthropic's anthropics/life-sciences repository), is one flat list of what couldn't be found, verified or searched, plus the anomaly flags that affect the reader. Notes about the run itself, such as available tools or connectors, whether it was unattended and what was downloaded, go in `iteration_notes` in progress.json. A run note is mentioned in two cases only. Where it limits a stated fact, a clause goes beside that fact. Where it limits how completely competitors were searched, the map names the registries, regions or source types not covered and what may be missed.